**What a Claude streaming client should be ready for**

A client that receives a Messages API response piece by piece over server-sent events is using message streaming. If streaming classifiers halt that response over a possible policy violation, its `stop_reason` is `"refusal"`, a case called a streaming refusal. Tool input may also come through while Claude is writing it, with JSON that the server has neither buffered nor checked, and that behavior is fine-grained tool streaming. One exception applies to models later than Claude 5.5, where the input of a strict (schema-following) tool may show up in bigger pieces or in one delivery.